**Showing a reply as it is written and keeping the whole thing**

Priya builds a recipe assistant for a cooking site. She wants Claude's answer to appear on screen piece by piece, and she also needs the complete answer afterward to save it. Her first version stitches fragments together with code she wrote herself.

The Anthropic TypeScript SDK already does this work. `anthropic.messages.stream({ … }, options?)` returns a `MessageStream`, an object that emits events, has an async iterator, and exposes helper methods that accumulate stream events into a convenient shape such as a full message. Priya listens for text while it arrives and asks for the assembled message at the end.

```ts
import Anthropic from '@anthropic-ai/sdk';

const anthropic = new Anthropic();

const stream = anthropic.messages.stream({
  model: 'claude-sonnet-5-6',
  max_tokens: 1024,
  messages: [{ role: 'user', content: 'Suggest a lentil soup recipe.' }],
});

stream.on('text', (textDelta) => console.log(textDelta));
const message = await stream.finalMessage();
```